**Internal help desk thread: two `/claude-api` questions**

**Ticket.** I work on a TypeScript product that our customers use to talk to Claude. First, our code rewrites earlier conversation turns, and the `thinking` blocks end up invalid. Second, I typed `/claude-api customer-zdr-eligibility` and it is not available. Also, did I need to type anything at all?

**Reply.** Starting with the last question: `claude-api`, the Agent Skill that gives Claude API and SDK reference material, activates either automatically or manually. An import of `@anthropic-ai/sdk` (or `anthropic` in Python) triggers it. So does asking Claude to build, debug, or optimize something with the Claude API, an Anthropic SDK, or Claude Managed Agents (beta). A third trigger is adding, modifying, or tuning a model reference or a Claude feature in a file: prompt caching, adaptive thinking, compaction, tool use, batch, files, citations, or memory. General programming, ML/data-science work, and code importing other AI SDKs such as OpenAI leave it inactive. Manual invocation means typing `/claude-api`, optionally with a subcommand or prose, wherever the skill is installed.

For the history edits, run:

```text
/claude-api preserved-thinking-migration
```

It finds the edits that invalidate `thinking` blocks, measures them, and fixes them.

The `customer-zdr-eligibility` subcommand writes code that checks which end customers are eligible for zero data retention (ZDR). Check four things:
1. Claude Code is on the latest version.
2. It is not running through a cloud platform.
3. It is not running through a Claude apps gateway.
4. Telemetry is on.

The related `/claude-api user-profiles` subcommand changes code to create user profiles and attribute requests for end customers. It comes with the skill bundled in the latest Claude Code, so one update serves both.